**`EncryptAndDecryptThroughS3`**

`EncryptAndDecryptThroughS3` is a statement that appears in the policies of the verify, transcripts and review roles in the Enterprise Frontier Safeguards (EFS) Terraform file for a customer-held Amazon S3 bucket on Claude Platform. It allows `kms:GenerateDataKey` and `kms:Decrypt` on the KMS key that encrypts the bucket. A `kms:ViaService` condition limits both actions to use through S3.

```hcl
{
  Sid       = "EncryptAndDecryptThroughS3"
  Effect    = "Allow"
  Action    = ["kms:GenerateDataKey", "kms:Decrypt"]
  Resource  = aws_kms_key.retention.arn
  Condition = { StringEquals = { "kms:ViaService" = local.s3_via_service } }
},
```